A `409` from an organization webhooks request (Claude API, beta, `/v1/organizations/webhooks`) can signal a concurrent change: some other request modified the organization's endpoints at the same moment. The remedy for this case is to send the request again. The same status has a separate cause, a request that would leave two enabled endpoints sharing a URL.